**When does offering ZDR to end customers apply, and is there a deadline?**

*Short version please: when do we do this, and by when?*

Offer zero data retention (ZDR) to eligible end customers, meaning your own customers, when their requests run on Claude models that require data retention. Finish Anthropic's setup steps (accepting the terms, checking eligibility and separating traffic) before you offer ZDR on those models to any end customer. One exception exists: if Anthropic gave your company a later date for a particular model, that date is your deadline for completing the steps for that model. A later date doesn't necessarily postpone everything, since you might have to accept the terms ahead of it.